An assertion that passes 100% of the time both with and without a skill may not differentiate the skill's value, and an eval with high variance may be flaky or model-dependent. These are two of the sample analyzer observations in the schemas reference for skill-creator (anthropics/claude-plugins-official). The other two samples point out expectations that without-skill runs consistently fail and weigh added execution time against an improved pass rate. Freeform observations of this kind go in the top-level `notes` field of `benchmark.json`, which Benchmark mode outputs. One sample reads:

```json
"Skill adds 13s average execution time but improves pass rate by 50%"
```